Acting on Richpanel helpdesk conversations from Claude is the job of ten tools. Messages, drafts and notes are covered by `send_message`, `create_draft` and `add_private_note`. Assignment, snoozing and updates use `assign_conversation`, `snooze_conversation`, `update_conversation` and `update_conversation_status`. Tags are handled by `create_tag`, `add_tags_to_conversation` and `remove_tags_from_conversation`. These ten belong to the set of 21 tools in the Richpanel AI connector for Claude.